Will the storyboards come back, and in which version? An animation studio asks this before leaving 0.16.x, the release it rolled back to on self-hosted Claude Managed Agents with Docker Compose. Since the rollback, its shot-list agent has found nothing from earlier work in `/workspace`.

Releases 0.16.x and earlier don't mount session volumes, though the volumes stay on disk. For a session that was not archived, deleted, or lost in a restore, upgrading again returns the files to `/workspace` as they were before the rollback. Files the agent created on 0.16.x last only until the sandbox stops, so the studio shouldn't expect those edits to appear.

Sessions that were archived, deleted, or lost in a restore get the opposite treatment. The upgrade deletes their volumes, even with idle cleanup (automatic deletion after a set idle time) turned off, so those must be copied beforehand.